**Am I right that batch requests to Claude fall under zero data retention, since they're just Messages requests underneath?**

No. The Message Batches API is not eligible for zero data retention (ZDR), even though a batch is made up of Messages requests. The reason lies in how the feature works: batches are processed asynchronously, with results retrieved later, and that requires storage. Data is retained for 29 days. The same number governs downloads, as batch results stay available for 29 days after the batch is created. Eligibility here belongs to the Message Batches API as a feature, so don't infer it from the kind of request the batch contains.